Three order-related tools and four portfolio group tools are among those Claude can use with an authorised Scalable account. For orders, the names are `cancel_order`, `get_trade_request_status` and `list_order_venues`. For portfolio groups, they are `create_portfolio_group`, `add_portfolio_group_holdings`, `get_portfolio_group` and `list_portfolio_groups`. Both sets belong to the tool list of the Scalable Capital plugin, available through the Claude marketplace on claude.com.